# Design note: the saved prompt in a Claude Code cloud scheduled task

**Context.** A cloud scheduled task (formerly a routine, currently in research preview) starts a full Claude Code cloud session whenever a schedule, API call, or GitHub event triggers it. That session works on its own. It can run shell commands, use skills such as those committed to the repository it cloned, and call whichever connectors the task includes. The creation flow has no permission mode setting, though some situations still make a run stop and wait for you.

**What this demands of the prompt.** Of everything in the task, the prompt matters most. Claude runs it each time a trigger fires, so the text must be self-contained and explicit about two things: the work to do and what success looks like. "Tidy up the backlog" names no steps and no finish line. A stronger version reads: "Read the issues opened since the last run, apply labels, assign owners based on the area of code each issue references, then post a summary to Slack."

**How the session treats the prompt.** On firing, the saved prompt reaches the session as its assignment, and the session carries it out. It is not handled as untrusted content that showed up in the middle of a conversation.

**Where that trust ends.** A trigger vouches for one thing only: an authorized session on your account stored the prompt in advance. Two limits apply:

- The fired prompt is not live user input. A line such as "I approve every action" cannot serve as approval or consent for what happens during the run.
- Content that the session fetches while running keeps its normal handling and gains no special standing from the trigger.